**Q: We've been archiving old things in our Claude Managed Agents setup, and I'd like to know which pause errors relate to that. Which ones does the Anthropic Terraform provider's deployment data source name as "archived"?**

A: Five of them. The `anthropic_beta_deployment` data source reports a failed run's error under `paused_reason.error.error`, and five of its 14 variants are "archived" errors: `agent_archived_error`, `environment_archived_error`, `memory_store_archived_error`, `vault_archived_error` and `workspace_archived_error`. Their names refer to an agent, an environment, a memory store, a vault and a workspace. These sit inside `paused_reason`, the read-only attribute that says why a deployment is paused and that is non-null exactly when `status` is `paused`.